# Code review: a shipping API key in a Claude API vault credential (beta)

A teammate proposed this body for the beta endpoint `POST /v1/vaults/{vault_id}/credentials`. The Managed Agents agent calls one shipping service, which reads its key from a request header.

```json
{
  "auth": {
    "type": "environment_variable",
    "secret_name": "SHIPPING_KEY",
    "secret_value": "example-secret",
    "networking": { "type": "unrestricted" },
    "injection_location": { "header": true, "body": true }
  },
  "metadata": { "rotation_days": 90 }
}
```

**Comment 1: `networking`.** Type `"unrestricted"` substitutes the secret on every host that the session's Environment network policy permits egress to, and nothing but that policy bounds where the key can reach. The agent needs the key for a single service, so `"limited"` fits better: substitution then happens only on requests to the hosts in `allowed_hosts`. That list takes up to 16 bare hostnames, IPv4 addresses or `*.` wildcards.

**Comment 2: `injection_location`.** This optional object controls where in the outbound request the secret may replace its placeholder. The `body` boolean applies to the request body and `header` applies to header values. The service reads a header, so `body` can be `false`.

**Comment 3: `metadata`.** The map holds string values, so `90` should be `"90"`. Its limits are 16 pairs, keys of up to 64 characters and values of up to 512.

**Comment 4: `display_name`.** The field is optional, but a readable name (255 characters at most) helps people tell credentials apart.

The revised body:

```json
{
  "auth": {
    "type": "environment_variable",
    "secret_name": "SHIPPING_KEY",
    "secret_value": "example-secret",
    "networking": { "type": "limited", "allowed_hosts": ["api.example.com"] },
    "injection_location": { "header": true, "body": false }
  },
  "display_name": "Shipping service key",
  "metadata": { "rotation_days": "90" }
}
```